A recruiting platform rewrites job ads in bulk, and its Java code has a helper that builds the settings for one ad: model, token limit, prompt. Wanting a beta feature, the developer looks for a place in that helper to switch it on.

The switch sits one level up. For the Message Batches API (asynchronous Messages API requests), the Claude Java SDK puts `.addBeta(...)` on the outer `BatchCreateParams` builder, not on the per-request `BatchCreateParams.Request.Params` builder:

```java
import com.anthropic.models.beta.messages.batches.BatchCreateParams;

client.beta().messages().batches().create(BatchCreateParams.builder()
    .addBeta(betaName) // outer builder
    .addRequest(BatchCreateParams.Request.builder()
        .customId("ad-1")
        .params(BatchCreateParams.Request.Params.builder()
            .model(model)
            .maxTokens(16000L)
            .addUserMessage("Rewrite this job ad: ...")
            .build())
        .build())
    .build());
```

`betaName` holds the beta's identifier, and `model` holds a model that supports that beta. The call goes through `client.beta().messages().batches()`, with the params class imported from the beta package shown above.